The message “This subscription couldn’t be linked” comes from Claude Platform's Verification Portal after it has verified a Microsoft Azure subscription but failed to link it. Reach out to your Anthropic account team and give them the ID of the subscription. Don't alter the setup in Azure, because access was verified successfully.